**`user.interrupt` reaches scripts in async-tool sessions**

`user.interrupt` has an additional effect when a Claude Managed Agents (beta) session has async tools. In such a session, the agent writes scripts and makes its tool calls from them. Besides stopping the agent, the interrupt ends each unfinished script on the threads that it reaches, and the tool calls belonging to those scripts are closed.